**`external_storage.create` in the Python SDK**

`client.beta.organization.external_storage.create` registers an Amazon S3 bucket as an External Storage, Anthropic's record of a bucket used for customer-owned storage in Enterprise Frontier Safeguards (beta). It takes a `display_name` and a `provider_config` that identifies the bucket. The returned object exposes `id` and `status.type`.

```python
client = anthropic.Anthropic()

storage = client.beta.organization.external_storage.create(
    display_name="Claude retention",
    provider_config={
        "type": "aws",
        "account_id": "111122223333",
        "bucket_name": "acme-claude-retention",
        "region": "us-east-1",
    },
)

print(f"id: {storage.id}")
print(f"status: {storage.status.type}")
```